**Matching the look of an existing UGC reference image**

To have an edited avatar picture keep the appearance of the original, a nano-banana-2 prompt should ask the model to "match the lighting and grain of @Image1", with `@Image1` standing for the reference image. Asking for higher quality works against that aim: the quickdesign plugin's UGC video pipeline reports that terms like "8K", "studio quality" or "photo-realistic" cause nano-banana-2 to regenerate the image. The pipeline classes these as quality-upgrade words and tells Claude to remove them from the edit prompt.